**Q: Is there a special memory API behind the workshop agent saving notes, or is it something I already know how to build?**

It's an ordinary tool. The Agent SDK workshop demo (Claude Agent SDK, Python) writes memories using the standard `@tool` decorator pattern, the same one behind its research tools. The demo's `make_memory_server()` returns the MCP server, a bundle of tools, which is added under the name `memory`. Its two tools are then put on the allowlist:

```python
mcp_servers["memory"] = make_memory_server()
allowed_tools.extend(["mcp__memory__save_memory", "mcp__memory__list_memories"])
```

With that in place, the agent can call `save_memory(category, note)` to persist something. In the console, a call looks like this:

```
→ calling mcp__memory__save_memory(category='preferences', note='User prefers bullet points over prose paragraphs')
```